The organization that carries your customers' traffic is treated differently from your other organizations if you offer the beta Enterprise Frontier Safeguards to customers, whether on Claude Models on Google Cloud (Anthropic managed), Claude Platform or Claude Platform on AWS. It alone follows a different set of rules for Access Transparency, the feature that records Anthropic personnel access to the data it covers. For an inventory of where Access Transparency is on, by organization and workspace, ask your Anthropic account team.